# Header reference: the Compliance API file content response

Download file content, a Compliance API endpoint for Claude Enterprise organizations, streams a claude.ai file as chunked binary data. Four headers accompany it.

| Header | What it holds |
| --- | --- |
| `Transfer-Encoding` | Always `chunked`. |
| `Content-Disposition` | `attachment; filename*=utf-8''<percent-encoded filename>`, the RFC 5987 extended form, for ASCII and non-ASCII names alike. |
| `Content-MD5` | The MD5 digest of the served bytes, base64-encoded per RFC 1864. |
| `Content-Type` | The MIME type recorded for the stored content. |

**`Content-Type` can mislead.** The body is whatever claude.ai stored, which may differ from the upload. An image can arrive as a processed copy. Some documents attached to chats, such as Word files, PowerPoint files and some PDFs, are kept only as extracted text. That text is served under the original file name, the header can still name the original format, and the original document cannot be obtained through the Compliance API. The metadata is split in the same way: `size_bytes` and `md5` describe the stored content, while the file name and `mime_type` may describe the uploaded document. Inspect the returned bytes to learn the real format.

**`Content-Disposition` needs handling.** curl's `--remote-header-name` (`-J`) option ignores the `filename*` form, so pass `--output` with a name of your own. Scripts can decode `filename*`, or use the `filename` field from the chat messages or Get file metadata response. Whichever you use, the name is untrusted as an output path. Reduce it to the base name, permit only characters that are safe on your filesystem, and reject it if it starts with `-` or `.`.